An on-call engineer at a game studio gets paged whenever the grading of an agent's work takes longer than a fixed timer allows. Some pages are false alarms, because a slow check looks the same to the timer as a frozen one.

The agent runs as a Managed Agents session on the Claude API (beta), and its event stream carries a better signal. `BetaManagedAgentsSpanOutcomeEvaluationOngoingEvent` is a periodic heartbeat, emitted while an outcome evaluation cycle is in progress. It appears between the corresponding `span.outcome_evaluation_start` and `span.outcome_evaluation_end` events, and it distinguishes an evaluation that is actively running from one that is stuck.

She can read `GET /v1/sessions/{session_id}/events/stream`, reset her timer on every heartbeat, and page only when heartbeats stop arriving and no `span.outcome_evaluation_end` event has closed the cycle.